A small agency that builds chat assistants for hotels runs its onboarding from spreadsheets. Nobody there can call an API to fetch Anthropic's list of qualifying customers, and they wonder how to stay current.

A platform that offers Enterprise Frontier Safeguards (EFS) on Claude Platform but can't use the API can ask its Anthropic account team for the eligibility list and for each new version. The account team sends each one as a CSV file with that version's ID.

The same team handles another problem. If a request that marks a customer as eligible returns a 403 error, ask the account team.

Neither route applies when the agency's customers apply to Anthropic directly. In that setup the platform doesn't get the list or mark customers, and the 403 on a mark is expected and needs no fix.